A hobbyist rents a small Linux server for a side project and starts the Claude Code installer on it. Partway through, the terminal prints a single word, `Killed`, and stops. When a Claude Code install on Linux ends this way, the fix is to free memory or to add swap space, which is disk space that the system uses as overflow memory.

A longer message looks similar and is handled differently. For `Installation was killed before it could finish`, no single remedy applies: the fix depends on the exit code, the number that the process reports when it ends. The hobbyist should note that code and fix the cause that goes with it.

A third interruption is simpler. If `Raw mode is not supported` appears during the Claude Code install, rerun the installer.